"New chat" is the sidebar item that starts a chat in the new look in Claude, the beta layout for the web and Claude Desktop rolling out gradually on Free, Pro, Max and Ultra plans. Hovering over it reveals an arrow, which some people see as "Create." Click that control to start a project, doc, deck or design. Templates are under the same arrow (or Create), and they are also under New in Library.